Progressive disclosure is the loading model behind Agent Skills on Claude Platform. A Skill is a directory of instructions, code and reference files, and Claude brings it into context in three stages. Level 1, the metadata, is loaded at startup every time. Level 2, the instructions, arrives once the Skill is triggered. Level 3+, the bundled resources and code, is loaded only as a task calls for it. Because of this staging, Claude's context window holds only the relevant content at any moment.